Christel Buchanan, Founder and CEO of the no-code platform ChatAndBuild, said in Anthropic's case study that the company faced "three seemingly impossible challenges." The first was enabling a grandmother in rural Thailand to build sophisticated AI applications in her native language with the same power as a Stanford CS graduate. The second was creating AI agents that learn, remember and grow more valuable over time. The third was scaling to millions of cognitive assets while maintaining safety and performance.